**First Claude request missing from my traces (Java)**

*My app sends a warm-up request to the Claude API at startup through the Anthropic Java SDK, and my OpenTelemetry setup runs a few lines further down. Should I expect that warm-up call to be traced?*

Don't count on it. The rule for the Anthropic Java SDK is that an OpenTelemetry tracer provider, the object your span processors and exporters are attached to, has to be registered before the first call you want traced. Your warm-up request runs ahead of that point. If you want a span for it, move the registration above it:

```java
OpenTelemetrySdk.builder()
    .setTracerProvider(tracerProvider)
    .setPropagators(ContextPropagators.create(W3CTraceContextPropagator.getInstance()))
    .buildAndRegisterGlobal();

var client = AnthropicOkHttpClient.fromEnv();
// warm-up call and all later calls go here
```